Quality control (QC) procedures in Section 10.8 of the clinical-trial-protocol skill, from Anthropic's `anthropics/life-sciences` repository, start with data quality: automated range, consistency and logic edit checks in the electronic case report form (eCRF), plus query management and resolution. For protocol compliance, all deviations are documented and tracked, and corrective and preventive actions (CAPA) are implemented for recurring ones. Quality metrics, namely query rates, deviation rates, enrollment rates and monitoring findings, are tracked over time and reviewed at study team meetings.